# Timeline: a recorded session seen through `RecordingControls`

`RecordingControls` is the example TypeScript React component in the cloud recording guide for the Zoom Video SDK for Web, which belongs to the video-sdk skill of the partner-built Zoom plugin in anthropics/knowledge-work-plugins. This timeline follows it through a session with individual recording enabled, a mode in which participants must consent.

**The component renders.** Its parent passes two props, typed with the `VideoClient` import that comes, along with `RecordingStatus`, from `@zoom/videosdk`:

```typescript
import { VideoClient, RecordingStatus } from '@zoom/videosdk';

interface RecordingControlsProps {
  client: typeof VideoClient;
  isHost: boolean;
}
```

**The effect subscribes.** A `useEffect` whose dependency array is `[client, recordingClient]` registers two listeners through `client.on`, one for `recording-change` and one for `individual-recording-change`. Here `recordingClient` is the result of `client.getRecordingClient()`.

**Recording state changes.** Whenever `recording-change` fires, its handler stores `payload.state` as the component's status.

**A consent request arrives.** Listening to `individual-recording-change` is how an app handles consent for individual recording. The handler checks for `payload.state === 'Ask'` and, on a match, displays the consent dialog.

**The participant answers.** Accept awaits `recordingClient.acceptIndividualRecording()`, Decline awaits `recordingClient.declineIndividualRecording()`, and either choice closes the dialog after the call completes.

**The effect cleans up.** Its cleanup function removes both listeners:

```typescript
client.off('recording-change', handleRecordingChange);
client.off('individual-recording-change', handleIndividualRecording);
```

**The session ends.** The guide says that cloud recordings are available in the Zoom portal and appear in the account after this point.